While mapping ports for an e-learning platform's grading agents, an operations engineer notices the agent server listening on port 8410 on all of the host's network interfaces. She wants to know what the port does and whether it can move.

On a self-hosted Claude Managed Agents server, this is the second listener, and it serves only the egress gateway, the component through which sandboxes reach allowed public hosts. Its address is `egress.gateway_listen` (`CMA_EGRESS__GATEWAY_LISTEN`). The default, `:8410`, listens on every interface. To use a different address, set a new value:

```yaml
egress:
  gateway_enabled: true
  gateway_listen: ":8500"
```

The excerpt omits the other required gateway settings. Don't confuse this address with `egress.gateway_proxy_address`, which is the `host:port` at which sandboxes reach the gateway's proxy port. Setting `gateway_listen` without `egress.gateway_enabled: true` prevents the server from starting.